The Anthropic SDK for PHP requires PHP 8.1.0 or later. This SDK is the library, published on Packagist as `anthropic-ai/sdk`, that lets PHP applications use the Claude API. An application on a PHP release older than 8.1.0 does not meet the requirement. The PHP version is one of two prerequisites; the other is a PSR-18 HTTP client, such as Guzzle, installed in the project.